Months ago, Ingrid added a deployment bot to her team's workspace with admin rights to get a launch out. Now she wants to scale it back, and her plan is to remove the bot and add it again with a smaller role.

The removal isn't needed. With the Claude API, when a service account is already an explicit member of a workspace, calling `POST /v1/organizations/workspaces/{workspace_id}/service_accounts` for it replaces its `workspace_role` with the value in the request. One call does the change:

```json
{
  "service_account_id": "svac_01SDCCSbTxrXDpWc1phhtcfK",
  "workspace_role": "workspace_restricted_developer"
}
```

The same behavior means that a script re-running this call with a different role overwrites the existing role. Ingrid authenticates with an OAuth access token carrying the `org:admin` scope, because Admin API keys are not accepted here.